**How do I get someone out of Claude Enterprise right now and keep them out?**

*I've never done this. HR just called, and the person may have Claude open on their screen at this moment.*

Take three steps, in this order:

1. Sign the person out of your identity provider (the system that handles your single sign-on).
2. Sign them out of Claude. The Admin API call, in beta, is `POST /v1/organizations/users/{user_id}/sign_out`.
3. Remove them with `DELETE /v1/organizations/users/{user_id}`, or, if your organization requires single sign-on, disable their identity provider account.

Jumping straight to disabling the account is risky, because sessions that are already open might keep running. Stopping at step 2 isn't enough either, since a signed-out member can sign back in immediately. Under SCIM provisioning, the removal request returns 400.